**The MCP client and its place in an application**

The Model Context Protocol (MCP) lets an application use tools offered by MCP servers, such as an MCP server for GitHub. The component that makes the connection is the MCP client. It serves as the communication bridge between the application's own server and the MCP servers, and it is the application's access point to every tool that an MCP server provides.

The word "server" has two meanings here. The application's server is the program that receives questions from users and sends requests to Claude. The MCP server is a separate component that provides tools. In a typical architecture, the MCP client lives inside the application's server and talks to the MCP server in both directions, sending requests out and receiving results back.

After the connection is made, the client and the MCP server exchange specific message types defined in the MCP specification. Two pairs are the main ones a developer works with: `ListToolsRequest` with `ListToolsResult`, and `CallToolRequest` with `CallToolResult`. The first pair covers finding out which tools exist, and the second covers running one of them.

The MCP client handles this message exchange and the protocol details on the application's behalf. The application's server asks the client for the available tools or asks it to run a tool, and the client sends the matching message to the MCP server. Developers can therefore concentrate on application logic while still reaching external tools and data sources.